Before the marketing team at a language school adds a new tool to Claude, their IT administrator, Mei, wants a simple answer: when the team works live on its Facebook and Instagram ads, which address does the tool talk to?

The tool in question is Meta Ads Skills by PaidSync.ai, a plugin on the Claude marketplace. Alongside its skills, the plugin includes a connector named Paidsync, and that connector connects to `mcp.paidsync.ai`. This is the address Mei can write down for her records. The bundled connector is what lets the plugin work live. The other route is to work from Ads Manager exports, so Mei can tell the team that the connector belongs to the live option.